**Does somebody have to review every line in claude.ai Security posture by hand? We're a small team.**

No. Security posture, the Organization settings page that compares your Claude settings with Anthropic's recommended security controls, includes a kind called automatic controls, and `sso_enabled` is one of them. For these, an automatic check compares the control's current value (`current_value`) with its recommended value (`desired_state`), and that comparison produces the result.

There is one exception to know about. The check decides the result unless an attestation is in effect, an attestation being a person's recorded statement about the control. If an admin has attested Accepted risk on an automatic control, for example, the control counts as `passed` although it isn't in place. The controls that depend on a person are the manual ones.